A response body whose `type` is `"service_account_workspace_member_deleted"` carries two IDs next to it. `service_account_id` holds a tagged ID of the form `svac_...`, and `workspace_id` holds one of the form `wrkspc_...`. Both repeat what the delete request named, so they do not confirm that a membership was actually removed: a call against the implicit default-workspace membership succeeds as a no-op. The Claude API sends this object for a successful call to Remove Workspace From Service Account, `DELETE /v1/organizations/service_accounts/{service_account_id}/workspaces/{workspace_id}`.